An inventory app for a chain of bike shops has its stock API at `api.example.com`. The team wants its Claude agent to reach that server while the agent's network access otherwise stays restricted. Claude Managed Agents (beta `managed-agents-2026-04-01`) handles this in the environment, the cloud configuration that sessions run with. With `"type": "limited"` networking, an `allowed_hosts` array names the specific hosts to permit. The array goes inside `config.networking`, next to `allow_package_managers` and `allow_mcp_servers`:

```bash
curl -X POST https://api.anthropic.com/v1/environments \
  -H "Content-Type: application/json" \
  -H "x-api-key: $ANTHROPIC_API_KEY" \
  -H "anthropic-version: 2026-10-21" \
  -H "anthropic-beta: managed-agents-2026-04-01" \
  -d '{
    "name": "restricted-env",
    "config": {
      "type": "cloud",
      "networking": {
        "type": "limited",
        "allow_package_managers": true,
        "allow_mcp_servers": true,
        "allowed_hosts": ["api.example.com"]
      }
    }
  }'
```

The entry here is the host name alone, `api.example.com`.